**Which API gives an executor an advisor on Anthropic-managed Google Cloud?**

A developer on Claude Models on Google Cloud (Anthropic managed) who wants a cheaper model to get strategic guidance from a stronger one has a single listed route: the Messages API, in beta. Managed Agents, which has advisor support on the Claude API and on Claude Platform on AWS, does not appear for this Google Cloud platform. The feature in question is the advisor tool, which pairs an executor model doing the task with an advisor model supplying plans.